A backend developer at a recruiting agency wants to keep a database row for every person her service asks to join the agency's Claude organization, and needs to know what comes back. A successful call to the Claude API's Create Invite endpoint (POST `/v1/organizations/invites`) returns HTTP status 200 and an invite object with ten fields:

- `id` and `type` identify the object.
- `email` and `role` give the invited address and the organization role.
- `status` holds the state of the invite.
- `invited_at` and `expires_at` record creation and expiry.
- `accepted_at` records acceptance, or is null.
- `created_by` names the sender, or is null if the sender isn't recorded.
- `rbac_group_ids` lists the RBAC groups to assign on acceptance (Claude Enterprise organizations), and is `[]` when there are none.

Her columns for `accepted_at` and `created_by` therefore have to allow nulls.